Two figures, 26 and 18, both appear as the number of connector skills in one Claude marketplace plugin for Claude Code. The 26 comes from the summary, which names Oracle, OCI, SaaS, JDBC, object storage, streaming, REST, Excel and multi-cloud data sources and adds dedicated guidance for DB2 and Azure SQL. The 18 comes from the longer description on that listing. The plugin in question is Oracle AI Data Platform Workbench Spark Connectors.